Switching clouds does not change the release stage of an agent that reads webpages or moves a mouse through Anthropic's Python or TypeScript SDK. Whether the requests go to Microsoft Foundry, Claude Platform on AWS, Amazon Bedrock, Google Cloud or the Claude API, the supported interface is the Messages API and the listed status reads Beta. Only select Claude models qualify. The feature in question is the pair of browser and computer use SDK toolsets.